Saving a brief, a memo, a report, a plan, a PRD (product requirements document), a meeting summary or a research document as an ActVox page has its own skill in the ActVox plugin for Claude. The steps run from research to structuring to writing, with the page written through the actvox MCP (Model Context Protocol) server. That skill is called actvox-document.